**Cost of a Resumable Messages turn**

Resumable Messages, a beta feature of the Claude API, charges by request rather than by turn. The feature lets one assistant turn pause and continue in later requests, and the API bills every request that it serves. That covers the opening call, each resuming request, and any retry. Each resuming request also counts the earlier output as input. Since a single turn can pause many times, the total keeps climbing as requests are added, so set a budget for the turn before you start resuming.